**Q: Header/body consistency checks in MCP over HTTP: server only?**

Both sides. The implementation requirements of MCP SEP-2243 (created 2026-02-04) say that the client and the server must each validate that the HTTP headers are consistent with the request body. The SEP mirrors JSON-RPC fields into headers on the Streamable HTTP transport, for example `method` into `Mcp-Method`, so the same value exists in two places. Consistency matters because a load balancer or gateway might route on the header while the MCP server executes from the body. A request with `Mcp-Name: foo` and `"params": {"name": "bar"}` is an example of an inconsistent pair, and the server must reject it.